**Skill, connector, and plugin in a single Claude request**

A skill, a connector, and a plugin each play a different part when you send Claude one request in chat, Cowork, or Claude Code. The skill holds your steps, format, or checklist, and Claude reads it when the request needs it. The connector is what Claude calls to read and act in a service you use. The plugin is an optional package that wraps both.